Access Transparency that is on for a single Claude Platform workspace produces `anthropic_access` records for that workspace only. These are the events in the Compliance API Activity Feed that show someone at Anthropic viewed your data. The organization's other workspaces get no such records, with one exception: they do when Access Transparency is on for the entire organization.